**`sandbox_runner.py`**

`sandbox_runner.py` runs inside each Sandbox in the Modal demo of the `anthropics/claude-quickstarts` repository. Its central call is:

```python
client.beta.environments.work.worker(...).handle_item()
```

That call builds the per-session tool context and downloads the agent's skills into `/workspace/skills/<name>/`, a step that fails in the demo's default setup because the skills API accepts only the environment key. It then runs a `SessionToolRunner`, which covers heartbeat, reconcile, the event stream, dispatch of `bash`, `read`, `write`, `edit`, `glob` and `grep`, and result posting. On exit it force-stops the work item. The Daytona demo uses an identical copy of the file.